Support agents at a travel company juggle several customers at once, and their notes keep ending up attached to the wrong person. A front-end developer is asked to build a notes panel that knows which conversation it belongs to.

An agent notes app is one of the scenarios in the contact-center skill of the partner-built Zoom plugin, found in Anthropic's knowledge-work-plugins repository. Its goal is notes that follow engagement context switching in Zoom Contact Center, where an engagement is the customer interaction that the agent is handling. The flow begins with three steps:

1. Call `config` on the Zoom Apps SDK with engagement capabilities.
2. Load `getEngagementContext` and `getEngagementStatus`.
3. Store notes by `engagementId`.

Because every note is keyed by `engagementId`, the developer's panel keeps a separate set of notes for each engagement rather than one shared text box.